A logistics company runs its software on AWS, while a recently acquired subsidiary builds on Google Cloud. Both teams want a dispatch assistant in which several agents split up route checks, with each agent's work inspectable separately. The lead engineer needs to know whether both teams can build it, and how mature the feature is.

Claude Managed Agents fits, and its session threads give each agent in a multiagent session a thread of its own. The feature is in beta, under the beta header `managed-agents-2026-04-01`. Four platforms offer it, each in beta: the Claude API, Amazon Bedrock, Claude Platform on AWS, and Claude Models on Google Cloud (Anthropic managed). The AWS team can therefore choose Amazon Bedrock or Claude Platform on AWS, and the subsidiary can use Claude Models on Google Cloud (Anthropic managed). In the Python SDK, the thread calls sit under `client.beta.sessions.threads`.